**Q: We're budgeting for Claude Enterprise. Is it one flat price, or will the bill move around from month to month?**

Plan for two separate costs. A Claude Enterprise plan has a fixed seat fee, which pays for access to the platform, and usage charges, which are billed on top of that fee according to what your team actually consumes. The seat portion is predictable once you know how many seats you need. The usage portion rises and falls with how much your people use Claude, so a budget built only on seats will come up short. Anthropic can also change Enterprise prices and plans at its discretion, so confirm the current figures before you commit to a long-range estimate.